Farah works on a Linux workstation with an old git, in a checkout that keeps its git directory in a separate location. When she asks Claude Code for a review of her local repository with `/ultrareview`, the upload is refused.

Claude Code 2.1.285 (September 29, 2026) changed how `/ultrareview` uploads on macOS and Linux:

- Uploading a local repository requires git 2.31 or newer.
- Checkouts made with `--separate-git-dir` are refused instead of being uploaded with an older method.
- On git 2.31 or newer, a partial clone is sent as a working-tree snapshot.
- Symbolic refs are left out of the upload, and a checkout whose current branch is a symbolic ref is refused with an explanation.

Farah has two things to fix. She upgrades git to 2.31 or newer, then runs `/ultrareview` from a checkout made without `--separate-git-dir`, on a branch that is not a symbolic ref.